The Global Burden of Disease (GBD) study is the work of the Institute for Health Metrics and Evaluation (IHME). The Claude marketplace listing for the IHME GBD connector, which lets users ask Claude about the study's data, characterizes it as "the largest and most comprehensive effort to quantify health loss across places and over time." That description is the listing's own claim about the study's size and scope.